`"updates"` is one of the values for `display` in the Messages API thinking configuration on Claude Sonnet 5.6. It returns only a summary of each progress update, meaning each note that the model writes between tool calls, and leaves out summaries of the reasoning. The value is gated behind a beta header: the request must include `thinking-display-updates-2026-08-18`.